**The limits of `except ResultError`**

`except ResultError` in the Claude Agent SDK for Python catches runs that end with a terminal error result, such as exceeding a turn or budget cap. It does not catch failures that produce no terminal result. A CLI process killed mid-run, or a connection that never opens, raises its own exception type, which escapes the typed catch. In the Claude Cookbook's scheduled repository reviewer, this means the `REVIEW-CYCLE-INCOMPLETE` failure line is not printed. The run still exits non-zero and never prints its completion line.